`endpoint.url_validation` is a Zoom webhook event that an integration must handle, according to the hard requirements in the "Server-to-Server OAuth With Webhooks" guide of the partner-built Zoom plugin (Anthropic's knowledge-work-plugins repository). The same list requires a public HTTPS webhook endpoint. It also requires verifying request signatures, and/or following Zoom's verification guidance. Within the plugin, URL validation and signature verification are covered by the zoom-webhooks skill.